**`span.model_request_end` events in Managed Agents**

`span.model_request_end` is the event type to look at for per-request detail in a Managed Agents session (beta API). Where it shows up depends on the feed. The session-level event feed carries these events only for the primary thread, which in a multiagent session is the orchestrator. Worker threads' `span.model_request_end` events are absent from it, so per-request usage for a worker must be read from that thread's own event feed.